**Q: We use Pydantic everywhere in our Python backend. Can our models define what a Claude Agent SDK agent returns, even when one model contains a list of another?**

Yes, and nesting works. Define ordinary `BaseModel` classes, where a field such as `steps: list[Step]` refers to another model. Generate the JSON Schema with `.model_json_schema()` on the top-level class, place it in the `output_format` argument of `ClaudeAgentOptions`, and pass that object as `options` to `query()` from `claude_agent_sdk`.

```python
from pydantic import BaseModel
from claude_agent_sdk import query, ClaudeAgentOptions

class Step(BaseModel):
    step_number: int
    description: str

class FeaturePlan(BaseModel):
    feature_name: str
    steps: list[Step]

options = ClaudeAgentOptions(
    output_format={
        "type": "json_schema",
        "schema": FeaturePlan.model_json_schema(),
    }
)

async def main():
    async for message in query(prompt="Plan dark mode for a React app.", options=options):
        ...
```

This is the SDK's structured outputs feature. When the agent finishes successfully, the result message carries validated data in `structured_output`.